Creating a test run, driving a reserved device, monitoring a run, running local Appium scripts and testing interactively are each handled by a separate skill for the Kobiton mobile testing platform. In that order, the five are create-test-run, drive-automation-session, monitor-test-run, run-automation-suite and run-interactive-session. Alongside them come two commands, /setup and /doctor, plus a hook called SessionStart that runs at the start of a session. All of these ship in the Claude marketplace plugin named Testing.